With no colleague to read his changes, the only programmer at a climbing gym wants a second pair of eyes on its membership app, one that can reach GitHub and leaves web browsing alone.

Claude Managed Agents (beta) handles this with one agent definition, here in Python on `claude-opus-5-6`:

```python
agent = client.beta.agents.create(
    name="Code Reviewer",
    model="claude-opus-5-6",
    system="You are a code review assistant with access to GitHub.",
    mcp_servers=[
        {"type": "url", "name": "github",
         "url": "https://api.githubcopilot.com/mcp/"},
    ],
    tools=[
        {
            "type": "agent_toolset_20260401",
            "configs": [
                {"name": "web_search", "enabled": False},
                {"name": "web_fetch", "enabled": False},
            ],
        },
        {"type": "mcp_toolset", "mcp_server_name": "github"},
    ],
)
```

`mcp_servers` declares the GitHub MCP server by URL, with no token. The `mcp_toolset` entry points to that server through `mcp_server_name`, which matches the declared name `"github"`. The `configs` list disables `web_search` and `web_fetch`. The membership repository is mounted afterward, when he creates a session.